At a game studio, build engineer Hyun-woo runs Claude Code sessions on the company's own machines. The script that prepares each checkout pulls down a very large set of assets and sometimes takes 45 minutes. He needs to know whether that long step will be allowed to finish.

On Claude Code's self-hosted runner, that script is a checkout hook, and version 2.1.307 gave it a default time limit. A checkout hook is stopped after 30 minutes by default, and stopping it fails the session's setup. A 45-minute hook would therefore break the session before it starts.

The limit is controlled by the `--checkout-hook-timeout-min` flag. Hyun-woo has two choices for a hook that needs longer: raise the flag's value above the time his hook takes, or set it to `0`.